Nothing needs editing in the deploy command that the Claude Console's **Connect storage** dialog provides for an Enterprise Frontier Safeguards (beta) bucket on Amazon S3. It arrives with your values in place, and success shows as `Successfully created/updated stack` together with the stack's name. Leave that name alone in particular, because the customer-owned storage CloudFormation template rejects every alternative. Its last part is a 20-character value called `RoleDigest`, which the command already contains, and the full form is `anthropic-storage-<RoleDigest>`.